**A Managed Agents call awaits approval, but no idle event arrives**

An application that detects pending approvals only by watching for the session to go idle can miss some of them in Claude Managed Agents. When async tools are in use, the waiting is limited to the one call that requested confirmation. That call still needs a `user.tool_confirmation` event from the client to approve or reject it. The signal that may be absent in this situation is `session.status_idle`, the event that otherwise accompanies a pause for approval.